`max_list_cost` holds the cap of a Claude Managed Agents session budget in two fields. Its `amount` is an integer string in minor currency units (cents), greater than 0 and without leading zeros: `"2500"` means $25.00 and `"50"` means fifty cents. A string is used so that float rounding never applies, and decimal forms like `"25.00"` are rejected. Its `currency` is an uppercase ISO-4217 code, with `USD` the only one supported.

```json
{"amount": "2500", "currency": "USD"}
```